Twenty-four hours from creation is all the time a Claude user has to fetch their exported data, and a second click may fail because the link can be single-use. Downloading immediately avoids both problems. Missing the window usually means running the export again to receive a fresh link, although that option is unavailable if the email was sent because a personal account closed. These limits apply to the emailed Claude data export download link.